`client.Files.Download` fetches the content of a Claude Managed Agents session file in the Anthropic Go SDK. It is called on `client.Files`, even though the session's files are listed through `client.Beta.Files`. The arguments are the context, the file ID and `anthropic.FileDownloadParams{}`. The bytes are in the response body, which the caller reads with `io.ReadAll` and then closes.

```go
resp, err := client.Files.Download(ctx, f.ID, anthropic.FileDownloadParams{})
if err != nil {
    panic(err)
}
data, err := io.ReadAll(resp.Body)
resp.Body.Close()
if err != nil {
    panic(err)
}
```